**Total beginner question: is a Claude Enterprise project tag a single word, like a hashtag you stick on a project?**

It is a pair, not a single word. A project tag (a beta feature of Claude Enterprise) is a label on a claude.ai project with two parts:

- The **tag key** names the category that you report on, for example `cost_code`.
- The **value** is the code within that category, for example `CC-4410`.

Setting `cost_code` to `CC-4410` on a project therefore says which category you are using and which code the project belongs to. One naming wrinkle can trip you up: claude.ai calls the tag key simply a tag. When a colleague points at a "tag" named `cost_code` in claude.ai, they are looking at the tag key.